`anthropic-version` is a request header accepted by the Claude API's beta Update API Key endpoint, `POST /v1/organizations/api_keys/{api_key_id}`. Its value is a string, and the endpoint marks it as optional. In the reference curl example for updating an API key, the header is set to the value `2026-10-21`:

```bash
-H 'anthropic-version: 2026-10-21'
```